Three APIs in Claude Enterprise have their full read side available through a single scope: Admin API user management (all read endpoints), the Compliance API (all read endpoints), and the Plugins API (all `GET` endpoints). A script that looks up roles, reads the Activity Feed, and checks plugin settings can therefore run on an Enterprise Admin API key with one read-only scope, `read:org_audit`, which only the primary owner can put on a key.